Irrelevance, non-use and death are the default states of, respectively, every new discovery, every new technology and every company, according to one guide to choosing research problems. Its remedy takes active effort from the scientist: pick the right metrics, then score well on at least one of the axes along which the project is evaluated. The bio-research plugin's Optimization Function Selection skill, in anthropics/knowledge-work-plugins, calls this statement "The Fundamental Truth".